A token budget for thinking is something a Claude API request sets only for older models. Code that still sends one after its model is changed to Claude Opus 5.5, Claude Opus 5.6 or Claude Sonnet 5.6 receives a 400 error. The setting to use on Opus 4.6 and later, Sonnet 4.6 and later, and Fable and Mythos 5, 5.1 and 5.2 is `thinking: {type: "adaptive"}`. The budgeted form reserved for older models is `thinking: {type: "enabled", budget_tokens: N}`.

```python
# Python SDK argument for Opus 4.6+, Sonnet 4.6+, Fable and Mythos 5/5.1/5.2
thinking = {"type": "adaptive"}
```